**Q: claude.ai calls our marketplace "Organization library", with a space. What goes after the @ when I install one of its plugins in Claude Code?**

Use the local name that Claude Code registered, not the display name. When you add a marketplace from claude.ai (v2.1.273 or later), Claude Code derives a local name from the one claude.ai lists, and that name begins with `claudeai-`. "Organization library" therefore turns into `claudeai-organization-library`.

Install from it in your shell like this, replacing `<plugin>` with the plugin's name:

```bash
claude plugin install <plugin>@claudeai-organization-library
```